**Could someone show a complete example of a Zod-defined tool for Claude in TypeScript, including the import path?**

Use the beta helper `betaZodTool` from the Anthropic TypeScript SDK, then hand the tool to the beta `toolRunner` method, which passes the model's inputs to your tool and sends the result back:

```typescript
import { betaZodTool } from "@anthropic-ai/sdk/helpers/beta/zod";
import { z } from "zod";

const anthropic = new Anthropic();

const weatherTool = betaZodTool({
  name: "get_weather",
  inputSchema: z.object({
    location: z.string()
  }),
  description: "Get the current weather in a given location",
  run: (input) => {
    return `The weather in ${input.location} is foggy and 60°F`;
  }
});

const finalMessage = await anthropic.beta.messages.toolRunner({
  model: "claude-opus-5-6",
  max_tokens: 1000,
  messages: [{ role: "user", content: "What is the weather in San Francisco?" }],
  tools: [weatherTool]
});

console.log(finalMessage.content);
```

The definition has a `name`, a Zod `inputSchema`, a `description` and a `run` function holding your logic. Awaiting `toolRunner` yields the final message, whose output is in `finalMessage.content`.